**Why generate the page instead of writing it by hand?**

*Beginner question. In a Claude API eval hillclimb, the session proposing changes also makes the custom results page. Why use a script, and does that mean the script can pull in anything?*

The script is needed because that session reads no transcripts itself; code assembles the page from the run files instead. It does not make every file safe to include. When the session opens the finished page to check it, it reads whatever the script embedded. If the script inlined a transcript from the held-out test split, the leak happens at that moment. Write the script so that test-split transcripts, artifacts and judge explanations become links only.